Players of a text-based mystery game question a suspect voiced by Claude. The developer noticed that the reasoning returned with each reply gives away who did it, and plans to stop the model from reasoning so that nothing leaks onto the screen.

That fix goes too far. Turning off thinking on Claude's Messages API makes Claude answer with no reasoning first, which lowers quality on tasks with several steps, and keeping an alibi consistent across clues is such a task. Many models also don't allow it; Claude Sonnet 5.6 always thinks.

When the only goal is to hide thinking text from users, the right control is the thinking `display` field. The developer leaves thinking on and sets `display` to `"omitted"`, one of its display values. The two approaches don't combine: once `thinking.type` is `"disabled"` or `"between_tools"`, the `thinking` object takes no other field.